**Q: Our MCP endpoint requires authentication, so I figured `cacheScope: "public"` is harmless there because only the logged-in caller ever sees the response. Am I missing something?**

Yes: authentication on the endpoint doesn't confine a public response to one caller. In the Model Context Protocol (MCP) specification, version 2026-07-28, a `cacheScope` of `"public"` declares that the response contains no user-specific data and can be safely shared. Servers MUST be aware that such responses may be shared between callers even when the result comes from an authenticated endpoint. Any client, shared gateway, or caching proxy MAY store the response and serve it to any user.

If the result depends on who is asking, use `"private"`. Private caches MUST NOT be shared across authorization contexts.